**Self-hosted Agent Proxy on IPv6-only networks**

The self-hosted Agent Proxy (public beta) runs on its own machine or Kubernetes pod in your network and forwards allowed requests from Claude Code sessions in a self-hosted environment. On an IPv6-only network it has a connectivity limit: it can't connect to IPv4-only hosts that the network reaches through NAT64. Check which hosts your sessions call against this limit before moving them behind the proxy.